# How to Prepare the Clinical Trial Protocol Skill for a First Run

The clinical-trial-protocol-skill, in Anthropic's anthropics/life-sciences GitHub repository, generates clinical trial protocols for medical devices or drugs. Alongside the required clinical trials MCP server, it relies on three resources.

**1. Install the Python packages.** The skill's SKILL.md lists these dependencies as required for Step 2:

```bash
pip install -r requirements.txt
```

There are two of them: scipy >= 1.11.0 for statistical calculations and numpy >= 1.24.0 for numerical operations. Their purpose is statistical sample size calculation for clinical protocols.

**2. Check the `assets/` directory.** Any `.md` file there counts as a clinical protocol template, meaning a reference for how a protocol is structured and what it should contain. The skill detects the available templates automatically and uses them dynamically.

**3. Know where the FDA research comes from.** FDA database access is built in and serves research on regulatory pathways. Step 1 draws on the device and drug databases 510(k), PMA, De Novo, Drugs@FDA, Orange Book and Purple Book. All of them are reached through direct FDA database URLs, with no generic web searches.

**4. Invoke the skill and pick a mode.** The skill instructs Claude to show a welcome menu, then stop and wait for a selection of 1, 2 or 3:

- Option 1, Research Only, runs Steps 0-1 and sets `execution_mode = "research_only"`.
- Option 2, Full Protocol, runs Steps 0-5 and sets `execution_mode = "full_protocol"`.
- Option 3 exits the skill.